Suppose a Go service calls `client.Messages.New()` inside a loop, executes each tool that the model requests, adds the results to the history, and calls again. The same structure appears in C# with `client.Messages.Create()`, in Java with `client.messages().create()`, and in Python with `client.messages.create()`, all of which correspond to `POST /v1/messages`. Most of that looping code goes away after a migration to Claude Managed Agents, which is in beta.